**Fields in the Get External Key sample response**

The Claude API's beta Get External Key endpoint, `GET /v1/organizations/external_keys/{external_key_id}`, has a sample 200 response with nine top-level fields: `id`, `attachment`, `created_at`, `display_name`, `geo`, `provider_config`, `type`, `updated_at` and `user_profile_id`. Two of them, `attachment` and `provider_config`, are nested objects in the sample, and the other seven are strings. The whole object is a `BetaExternalKey`, a CMEK external key config.